**The sensitive-data pattern for MCP URL mode elicitation**

URL mode elicitation for sensitive data is a non-normative example pattern in the Model Context Protocol (MCP), specification version 2026-07-28. It has five steps:

1. The server directs the user to a secure web page served over HTTPS.
2. The page presents a branded form on a domain the user trusts.
3. The user enters credentials directly into that form.
4. The server stores the credentials securely, bound to the user's identity.
5. Subsequent MCP requests use the stored credentials for API access.

Implementers should adapt the pattern to their requirements while maintaining security best practices. URL mode may change in future protocol revisions.